No single timeout value applies to a Zoom WebSocket connection, so a client should keep the link active with a keep-alive such as periodic pings. A developer looking for the maximum message size has to consult Zoom's own docs for the current limit. Both points are the position of `connection.md`, the Zoom plugin's WebSocket guide in anthropics/knowledge-work-plugins, which describes the timeout as varying and supplies no size figure itself.